A provider-relations manager at a health plan worries that a newly invented screening rule could flag honest clinics. She asks how a proposed rule is tested against claims known to be fine.

The propose-detectors step of the fraud-detection skill in Anthropic's anthropics/healthcare repository includes a false-positive sweep, the third of five scrutiny gates for a deterministic detector proposal. A candidate detector is a SQL predicate, a query condition that decides whether a claim is flagged. The gate runs that predicate against the clean claims in the corpus. PROPOSE-DETECTORS.md states the threshold as "≥1 hit → reject": a single hit on a clean claim is enough to reject the candidate.

For proposals that get through, the false-positive sweep result is recorded in `proposed-detectors.md`, so the manager can see the outcome of that test for each suggested detector.